**Q: Dropped RTMS WebSocket. How does the Zoom plugin's example reconnect?**

A: With exponential backoff, meaning the wait grows after each failure. In the RTMS manual WebSocket example of the partner-built Zoom plugin (anthropics/knowledge-work-plugins), the retry delay starts at 1000 ms and doubles after each close, up to 30000 ms. Close code 1000 marks an intentional close, so no reconnection follows it. The error handler only logs, because the connection will then close and trigger the reconnection.

```javascript
let retryDelay = 1000;

ws.on('close', (code, reason) => {
  console.log('Connection closed:', code, reason);

  // Don't reconnect if intentionally closed
  if (code === 1000) return;

  setTimeout(() => {
    reconnect();
  }, retryDelay);

  retryDelay = Math.min(retryDelay * 2, 30000);
});

ws.on('error', (error) => {
  console.error('WebSocket error:', error);
});
```